Someone who has read the Anthropic Education Report: The AI Fluency Index may want to see every AI fluency behavior that the report cites, laid out as a list. That complete list is available on Claude Academy, in its tutorial covering the 4 Ds of AI fluency and their behavioral indicators. The behaviors listed there are the ones cited in the report.